Who can unblock it? That is the question from a surveying firm's GIS developer, whose folder for converting field notes into map layers was rejected by the automated check in claude.ai. His team has since read every file and believes that it is harmless.

The folder is a custom Agent Skill, and the firm's Claude Enterprise organization runs **Plugin security scanning** on Skills uploaded or edited in claude.ai and Claude Cowork. A Skill that fails the scan is blocked from use, but two kinds of people can allow some failed Skills:

* organization owners
* members whose custom role can manage **Libraries**

The developer should bring the Skill to one of them. The option covers only some failed Skills, so this one may not qualify. The scan looks for signs of malicious behavior, so the manual review checklist is worth completing before anyone allows it.